A user checking in, or a resumed session picking up an eval hill-climbing run on a Claude app, needs to learn where things stand from a single screen. The `/claude-api hillclimb` loop supports this at any moment by keeping its summary file current. That file is `narrative.md`: it is the one to open when there is no full report viewer, and the full viewer displays it in the NARRATIVE panel.